**I assumed permissions on an MCP server were all-or-nothing in Claude Managed Agents. Am I stuck with one policy for the whole server?**

No. In Claude Managed Agents (beta), an `mcp_toolset` entry accepts per-tool permission overrides through a `configs` array, the same mechanism the built-in agent toolset uses. The policy in `default_config.permission_policy` covers the server's tools as a group, and each `configs` entry replaces that default for a single tool.

What differs is where the name comes from: set the entry's `name` to the tool name that the MCP server reports. You could, for instance, default a trusted server to `always_allow`, which runs calls with no check, and give one of its tools `always_ask`, which holds each call until you approve it.